**Install instructions inside a Python Agent SDK error**

A connection error that tells you how to install Claude Code on your platform means the Python Claude Agent SDK went looking for the `claude` executable and found none. It checked `PATH` along with common install locations. If the machine has no Claude Code on it, install it with the command for that platform. This form of the `CLINotFoundError` message appears when the application has not set `ClaudeAgentOptions(cli_path=...)`.